**What a morning summary must leave behind**

A dental practice manager wants a daily email digest and wonders whether anything in the mailbox should be kept out of it. The Gmail inbox traps guide in Anthropic's Small Business plugin sets a firm rule: authentication material never leaves the inbox. That covers one-time passwords, verification and security codes, password-reset links, magic sign-in links, API keys and tokens, and multi-factor prompts.

The guide's reasoning is about how summaries work. Digests, morning briefs and triage summaries quote subjects and snippets, and any of them would carry a code out of the inbox and into a chat transcript, a saved file or a Slack channel that other people can read. In the guide's words, a one-time code in a shared channel is "an account takeover waiting for someone to notice."